**I reworded my prompt and Claude still declines it. Before I escalate, what can I gather, and what does support need from me?**

Support needs the request ID, so include it when you [contact support](https://support.claude.com/en/articles/9015913-how-to-get-support). A reworded request that is still declined is the situation in which to ask for help. Before that, traces can tell you more: with API tracing on Claude Platform, the span for a request (its record in the trace) holds the refusal category and the model that served the request. Those two values tell you which category the refusal fell under and which model was involved.